**Q: My computer use agent ran fine until my harness hit its limit on advisor consults and removed the advisor from `tools`. The very next request got a 400. I suspect the old advisor calls still in the history are the cause. Am I right?**

Yes, that matches the behavior Anthropic describes. Each time the Claude API's advisor tool (beta) fires, it leaves a `server_tool_use` block named `"advisor"` and an `advisor_tool_result` block in your `messages` array. Once the advisor is dropped from the `tools` array, those earlier blocks are orphaned: they refer to a tool that is no longer declared, and the API returns a 400 on the next request. Hitting a conversation-wide cap is one trigger. Changing your config or switching models can drop the tool and cause the same error. Strip those blocks before sending any request without the advisor.